The Slack plugin is kept under `partner-built/slack` in Anthropic's `knowledge-work-plugins` repository on GitHub. It integrates Slack with Claude Code and provides tools for three kinds of work in Slack: searching, reading messages and sending messages. Alongside those tools, the plugin ships five slash commands, each prefixed with `/slack:`, and two skills named slack-messaging and slack-search.